**What adaptive thinking is on Claude Platform**

Adaptive thinking is the way Claude reasons on Claude Platform. For every request, Claude determines two things for itself: whether to think at all, and how long to keep going. The developer supplies no token budget. A hard request therefore receives the reasoning it needs, and a routine request comes back quickly.

Claude makes the call by weighing how complex the input is and whether reasoning would produce a better answer. A factual question may return with no thinking block (the part of a response that holds the reasoning), while a problem with many steps produces a long one. One test at the default effort setting shows the spread. Asking for a capital city used between 0 and 6 thinking tokens. Working through a pricing problem with two options used between 90 and 163.

The judgment is made afresh on each request. Inside a tool loop, where Claude calls a tool, receives a result and continues, thinking may appear ahead of the first call, following any result, or nowhere. An application has to accept responses of both kinds, those that contain thinking blocks and those that do not.

Two workloads suit this design well. One is mixed traffic, where easy and difficult requests arrive together. The other is agent work, where the amount of reasoning required shifts from one step to the next.

Left alone, Claude thinks as much as the request and the model's default effort call for. That default is the right starting point, and it should stay in place until your own tests reveal too much thinking or too little.